`CLAUDE_CODE_DEBUG_LOGS_DIR` overrides the path of Claude Code's debug log file, which otherwise is `~/.claude/debug/<session-id>.txt`. The variable changes only the location and does not switch debug mode on. Enable debug mode separately with the `--debug` flag, the `/debug` command, or the `DEBUG` environment variable. The `--debug-file` flag is the one-step alternative, since it sets the path and enables debug mode together.

```bash
export CLAUDE_CODE_DEBUG_LOGS_DIR="/home/you/claude-debug.txt"
claude --debug
```